Prompt cruft is leftover prompt material that survives a migration from an older Claude model and prompt to a current model. It can make a cheaper model tier fail an eval that the tier is able to pass. A measured migration on an ordinary-workload eval showed the effect: the lower tier at low effort failed while the cruft remained, and a re-probe (a new eval run of that same tier and effort) rescued it once the prompt was clean.